Only the first Linear workspace to install gets to own the bridge in the Linear × Claude Managed Agents quickstart; an install from a different workspace is refused and revoked. The reason is exposure. Each mention from an installed workspace starts a session under the Anthropic credentials of whoever operates the bridge, and no login protects the `/oauth/authorize` route.